Grade-level labels count as teacher words in Anthropic's `k12-lesson-differentiation` skill (k12-teacher-skills repository), so students do not see them on their pages. A student document shows a group letter in its `title`, and its `eyebrow`, `"[Grade] [Subject] · [standard_code]"`, says nothing about level. The teacher finds the mapping in the plan, where tier labels take a form like "Below (Group A)". Under this scheme the below, at and above tiers are called Group A, Group B and Group C respectively.